**Q: I'm new to the Google Drive API and want to make my first raw request. What URL do I hit, and how do I authenticate?**

The Google Drive API v3 endpoint reference in the google-drive-api skill (part of the google-drive plugin in the anthropics/claude-tag-plugins repository) gives two bases. Ordinary requests go to `https://www.googleapis.com/drive/v3/`, while content uploads use the `/upload/drive/v3/` path instead. Every request carries a bearer token in the `Authorization` header, and any request that sends a JSON body also declares its content type:

```
Authorization: Bearer ${GOOGLE_ACCESS_TOKEN}
Content-Type: application/json          # on any request with a JSON body
```

A request without a JSON body, such as `GET /about`, needs only the first of those two headers.